Keyword optimization in the `/kb-article` skill, which belongs to the customer-support plugin in Anthropic's knowledge-work-plugins repository, goes beyond the main search term. When Claude drafts a knowledge base article, the skill asks it to include common synonyms, with "delete/remove", "dashboard/home page" and "export/download" as its examples. It also asks for alternate phrasings in the overview that address the same issue from different angles. Finally, the article's category and tags should name product areas in a way that matches how customers think about the product.